Bolt's design system agent, built by StackBlitz on the Claude Agent SDK, starts by taking in everything a company has: Storybook sites, GitHub repositories, npm packages, Figma tokens and documentation files. Users point it at all of these, and it makes a thorough pass across each one, resolving conflicts, mapping design tokens and working out component variants. The output is a consolidated intermediate representation of the company's full design system.